**`ComponentProps` in the email agent demo**

`ComponentProps<StateType>` is the generic TypeScript props type for custom components in the UI state and components design of the claude-agent-sdk-demos email agent. A component is declared as `React.FC<ComponentProps<StateType>>`, with the type argument set to the shape of the UI state it renders. Two props arrive: `state`, containing the entire UI state object, and `onAction`.

```typescript
import { FinancialDashboardState } from '../ui-states/financial-dashboard';

export const Component: React.FC<ComponentProps<FinancialDashboardState>> = ({
  state,
  onAction
}) => {
  const { expenses, categories, monthlyTotals } = state;
  // ...
};
```